**A chat disappeared from the list after being relocated**

Owen runs a bike shop and planned his booking website in a claude.ai chat, with sketches and a price sheet attached. He relocated the chat into the place where Claude coordinates the site's development, and now it's missing from his usual list.

He used **Move to project**, part of Claude Code Projects (public beta; the option is on Pro, Max, Ultra, and Team plans with Projects, not Enterprise). For a chat, it starts a new thread in the project from a copy that includes the chat's messages and files. A thread is a separate session that does one piece of the project's work, so his planning continues there.

The original was archived. Owen finds it under **Archived** in his chats list, where he can delete it but can't unarchive it. Archived originals are generally deleted automatically, 14 days after the move at the earliest.